`provider_config` holds the `type`, `project_number`, `bucket_name`, and `region` of a Google Cloud External Storage, which is Anthropic's record of a bucket used for customer-owned storage in Enterprise Frontier Safeguards (beta). To change one of those fields before any workspace uses the bucket, delete the External Storage. Then register the bucket again through the Admin API with the values you want.